**Pull request description: reorder client options so the Claude Fable 5.2 fallback middleware takes effect**

**Context.** Our Go worker calls Claude Fable 5.2 (`claude-fable-5-2`) through a client built with a `bedrock.With...` option. We want refusal fallbacks, meaning that a policy decline gets served by another model and doesn't end the request.

**Why middleware.** The Claude Go SDK offers two mechanisms, and the platform decides between them. The server-side `Fallbacks` parameter (beta) is documented for the Claude API and Claude Models on Google Cloud (Anthropic managed), and for nothing else. We are on neither, so we register the client-side middleware from `lib/betafallback`.

**Bug.** The middleware was listed after the platform option. In that position it has no effect, and the SDK raises no error.

**Change.** In the sketch below, `...` stands for our existing arguments.

```go
// Before: silently inactive
client := anthropic.NewClient(
    bedrockOption, // the bedrock.With... option
    option.WithMiddleware(betafallback.BetaRefusalFallbackMiddleware(...)),
)

// After
client := anthropic.NewClient(
    option.WithMiddleware(betafallback.BetaRefusalFallbackMiddleware(...)),
    bedrockOption,
)
```

**Not changed.** The client-side mechanism has a second part, the per-conversation state, created with `betafallback.WithBetaFallbackState(&betafallback.BetaFallbackState{})`. That code stays as it is.

**Alternative rejected.** Attaching the middleware to the one call that needs it looked smaller, but with a `bedrock.With...` option a per-call middleware is just as silently inactive.

**Note for reviewers.** The ordering rule applies equally to clients that use a `vertex.With...` option, so apply it if we add one.